A water-utility analyst keeps a table with one row per nightly run of a meter-anomaly agent. Each row should open when the run begins and close with a result, and she needs a key that ties the two notifications together.

Claude Managed Agents (beta, header `managed-agents-2026-04-01`) sends three webhooks for scheduled deployment runs, the timed executions of a deployment. `deployment_run.started` marks the start. `deployment_run.succeeded` means the run created its session, and `deployment_run.failed` means it did not create one. Both closing events carry the same `data.id`, the run ID, as the started event, so `data.id` is her table key.

Two limits shape the table. "Succeeded" refers to creating the session and says nothing about the agent having finished its analysis. Only scheduled runs emit `deployment_run` events, so a manual run started for testing adds no row.